# Worked Example: Reviving an Error-Handling Proposal for MCP

Priya opened a pull request for a Specification Enhancement Proposal (SEP) before the Model Context Protocol (MCP) adopted its six-month release cycle. The SEP proposes consistent error handling. She reads the MCP roadmap updated on 2026-11-16 and works out her next moves.

**Is the pull request still usable?** It is. SEP pull requests that predate the release cycle stay valid, so Priya keeps the SEP number, the discussion thread and any decisions already completed. She does not close it and start again.

**Where does the topic sit?** The transport priority area, HTTP-Native Transport Unification and Hardening, lists two deliverables for the period: HTTP over stdio and caching. Beyond them, its maintainers want to look at three more subjects:

- standardized error handling across all surfaces,
- capability scoping for tool lists after SEP-2575,
- providing servers with configuration options in a secure way.

Her proposal matches the first subject. It has a line to the roadmap, although it is not one of the two listed deliverables.

**What is missing?** Ahead of its next formal review, the SEP needs a sponsor, either a working group or the Core Maintainer group, and it needs an entry in the SEP review queue. Priya raises the proposal with the relevant Working Group and seeks its support, since SEPs that combine Working Group backing with a clear roadmap connection move fastest.

**Which dates does she note?** The next release is targeted for March 30, 2027. She also writes down when planning opens for the two releases after it: late January 2027 for the September 2027 release, and late July 2027 for the March 2028 release.